**Q: Our Owner set organization policies in the Claude Code admin settings. We've since pointed our self-hosted runners at Google's Agent Platform. I assume those policies still apply in the sessions?**

They don't. When a Claude Code self-hosted environment (public beta, Team and Enterprise plans) sends model requests to Google Cloud's Agent Platform or to Amazon Bedrock, two kinds of claude.ai policy never arrive in the session: server-managed settings, and the organization policies an Owner configures in Claude Code admin settings. Since the session never receives them, Claude Code has nothing to enforce there.

Move every rule you depend on into the managed settings file that you bake into the runner image. The runner is the process you deploy to execute those sessions on your own infrastructure.